**Fixing `Microsoft Foundry authentication failed`**

The `Microsoft Foundry authentication failed` error in Claude Code is addressed first by refreshing whichever Azure credential you configured. Rotate `ANTHROPIC_FOUNDRY_API_KEY`, mint a fresh `ANTHROPIC_FOUNDRY_AUTH_TOKEN`, or sign in again so the default Microsoft Entra credential chain can work:

```bash
az login
```

If the credential is already current, confirm through Azure RBAC (role-based access control) that the identity has access to the Foundry resource. None of these steps apply when the hint says credentials are managed by this environment; retry or contact your administrator in that case.